**State model for outgoing events in a Claude Managed Agents UI**

An interface that sends events to a session can describe each one with three states. The transitions come from `processed_at`, the field that holds a timestamp once an event has finished processing.

- **Local:** rendered optimistically, with no server ID attached yet.
- **Pending:** seen on the stream with `event.processed_at == null`. A TypeScript client calls its own `onQueued(event.id)`.
- **Acknowledged:** seen with `processed_at` populated. The client calls `onProcessed(event.id, event.processed_at)`.

Leaving Local requires knowing which stream event belongs to which rendered item. The server chooses `event.id`, and the app makes the match itself, typically from what `events.send()` returns or by pairing items with events in first-in, first-out order.

Event types take different routes:

| Event sent | Route |
|---|---|
| `user.message` | Local, Pending, Acknowledged (two sightings) |
| `user.interrupt` | Local, Pending, Acknowledged (two sightings) |
| `user.define_outcome` | Local, Acknowledged |
| `user.custom_tool_result` | Local, Acknowledged |
| `user.tool_result` | Local, Acknowledged |
| `user.interrupt` while the session is paused at its budget | No sighting |

The model needs a direct edge from Local to Acknowledged. The three types that use it are processed on receipt, so their echo already carries a timestamp. A machine that allows Acknowledged only after a `null` sighting shows them as waiting forever.

The last row has no outgoing edge driven by the stream. That interrupt is accepted and then ignored, so the interface cannot rely on an echo to move it along.